`blockedMarketplaces`, a Claude Code managed setting for blocking plugin marketplaces, received a security fix in version 2.1.119 (April 23, 2026). After the fix, it correctly enforced entries that used `hostPattern` and entries that used `pathPattern`. The release notes labeled this change as a security item, and it covered those two entry types.